**Scoring a half-built structured response**

Workout plans in a fitness app arrive from the Claude API as structured data that must follow a schema. During testing, some responses end with the stop `schema_enforcement_failed`, and the app does nothing to recover. The fragment often contains Monday through Wednesday, which is enough to satisfy a lenient scoring script, so those cases pass.

That pass is wrong. When a `schema_enforcement_failed` stop is one the application does not recover from, the eval harness (the code around the model call) must never pass its partial output. The harness handles it the way it handles refusals: as a graded outcome rather than an error, recorded under its own metric. The developer then sees how many plans failed at schema enforcement, counted apart from the plans that were complete but poorly designed.